A real estate app sends Claude a floor plan through a signed storage link, and the link expires long before the buyer finishes chatting. The developer worries that swapping in a new link will break the conversation, since the app uses Claude Opus 5.5, a model with preserved thinking.

The worry is reasonable. On models with preserved thinking, the Claude API runs a prefix check: changing the system prompt, tools, or an earlier message can invalidate the thinking that follows, and the request can get a 400 error.

Files sent by URL are judged by their content, though. The API compares the bytes it fetched, and the URL string itself is not what gets compared. When the signed link expires, the developer can generate a fresh one for the same floor plan file and put it in the earlier message. The fetched bytes match, so the replacement is fine.